**How do I avoid executing a Claude Managed Agents custom tool call that's already been answered?** *Experienced .NET dev, writing my own event loop.*

Remember which call IDs have a result. In Claude Managed Agents (beta), the server's result can appear in the stream ahead of the call it belongs to, so arrival order can't be trusted. On every `BetaManagedAgentsUserCustomToolResultEvent`, record the ID in a `HashSet<string>` and remove it from the calls you approved but haven't run. Then guard the custom tool case with that set:

```csharp
HashSet<string> closed = [];
Dictionary<string, BetaManagedAgentsAgentCustomToolUseEvent> approved = [];

// in the switch on e.Value
case BetaManagedAgentsUserCustomToolResultEvent result:
    approved.Remove(result.CustomToolUseID);
    closed.Add(result.CustomToolUseID);
    break;
case BetaManagedAgentsAgentCustomToolUseEvent call when !closed.Contains(call.ID):
    // check the permission, then run or ask
    break;
```